Streaming, thinking display (the `display` field on the thinking configuration) and eager input streaming (showing a tool input while the model writes it) form a group of latency levers on the Claude API. Their effect falls more on how long the wait feels than on how long it is. That does not excuse them from quality testing. Each one needs an eval run, meaning a check of output quality on the application's own tasks, exactly as any other latency lever does.